One granting role is enough when a Claude Enterprise member has several custom roles: if the feature is on for the organization and any single role grants it, the member has it. The member can still switch it off in personal settings, which makes it unavailable to them. These two steps are called custom role permissions and the user-level setting in the feature access precedence chain.